One API request per loop pass, with a tool's result delivered to the model on the pass after the one that requested it: this is how automatic tool handling proceeds in the Anthropic Python SDK. The developer supplies the tools and iterates. When a response calls one of those tools, the SDK helper runs it and sends the result back. That helper is the tool runner, created through the beta namespace with `client.beta.messages.tool_runner(...)` and driven by `for message in runner:`.